**Predict the behavior: a short C# puzzle on Claude client options**

Read this fragment, which uses the Anthropic C# SDK to call the Claude API. `client` is an `AnthropicClient` created earlier, and `parameters` is a `MessageCreateParams` request object.

```csharp
var first = await client
    .WithOptions(options =>
        options with
        {
            BaseUrl = "https://example.com",
            Timeout = TimeSpan.FromSeconds(42),
        }
    )
    .Messages.Create(parameters);

var second = await client.Messages.Create(parameters);
```

**A. Where does the first call go, and how long may it take?**
It goes to `https://example.com` with a timeout of 42 seconds. The lambda uses a C# `with` expression to construct the modified options, and the timeout is expressed as a `TimeSpan`.

**B. Does the second call inherit those settings?**
No. `WithOptions` leaves the original client untouched, so `second` is fetched with whatever base URL and timeout `client` already had.

**C. Did the override require fresh connection and thread pools?**
It did not. The temporary configuration reuses the same connection and thread pools.

**D. Is `WithOptions` limited to the top-level client?**
The method can be called on any client or service, and the original service is likewise unaffected.

**E. Does either call return a stream of chunks?**
Neither does, and the method name shows it. Every streaming method in the Anthropic C# SDK carries a `Streaming` suffix, and `Create` has none. The rule holds even for a streaming method that has no non-streaming counterpart, so seeing the suffix doesn't prove that an unsuffixed twin exists. Methods with the suffix generally correspond to SSE (server-sent events) or JSONL responses.